# Zoom Events scopes in the Zoom plugin's classic OAuth reference

Anthropic's knowledge-work-plugins repository on GitHub holds a partner-built Zoom plugin, a Claude plugin for planning, building and debugging Zoom integrations. It lives under `partner-built/zoom-plugin`, and one of its files, `skills/oauth/references/classic-scopes.md`, catalogs Zoom's classic OAuth scopes. A scope is a named permission for an app, and the file pairs each scope with a short description and, in most cases, the APIs associated with it. The file credits its content to developers.zoom.us/docs/integrations/oauth-scopes/. Under the heading Zoom Events it gathers scopes for exhibitors, files, hubs, registrants, reports, sessions, speakers and ticket types, along with several others.

Many of these names come in pairs. For files, hubs, registrants, reports, sessions and speakers, every scope has a plain version and a version ending in `:admin`, and the two versions name an identical set of APIs. The registrant pair shows the pattern. Both `zoom_events_registrants:read` and `zoom_events_registrants:read:admin` are described as "View event registrants information", and both list two APIs: List registrants and List session attendees.

Hub scopes follow the same pairing but change their spelling between reading and writing. The noun is plural for reading and singular for writing:

- `zoom_events_hubs:read` and `zoom_events_hubs:read:admin` cover List hubs, List hub Hosts and List hub videos.
- `zoom_events_hub:write` and `zoom_events_hub:write:admin` cover creating a new hub host and removing a hub host.

A hub write scope therefore cannot be derived by swapping `read` for `write` in the name of the hub read scope, because the `s` has to be dropped as well.